Guests at a hotel text a concierge bot for the Wi-Fi network name or the checkout time, and replies feel slow. The developer added "keep your reasoning minimal" to the system prompt of the Claude Fable 5.2 bot, yet results are inconsistent.

The behavior comes from adaptive thinking, where Claude determines per request whether to reason and how long. On Claude Fable 5.2, Claude Sonnet 5.5, and Claude Haiku 5.5, a prompt doesn't reliably reduce thinking. The recommended control is to lower effort, the calibrated level that steers how much Claude thinks.

To confirm the effect, run the same requests before and after the change and read `thinking_tokens` in each response:

```json
{
  "usage": {
    "output_tokens": 505,
    "output_tokens_details": {
      "thinking_tokens": 163
    }
  }
}
```

Compare latency and answer quality too, since less thinking can lower quality on tasks that need it.